**I'm new to this. I installed someone else's Claude Code plugin and it shows an error about a path or manifest that was "not read". Whose job is it to fix that?**

If you only installed the plugin and don't maintain it, report the message to the plugin's author. That advice covers two messages. `path not read` means Claude Code skipped an MCP or LSP server file because of its path, so the plugin loads without those servers. `Plugin not loaded: its manifest ... was not read` means nothing from the plugin loads.

One case is yours to handle: when the manifest message's reason ends with `EACCES`, restore your execute permission on every directory leading to the manifest.